**Worked example: reviewing a flat retention number**

This hypothetical case applies the tips from the metrics-review skill in Anthropic's product-management plugin (anthropics/knowledge-work-plugins). Suppose a product team's first draft of a monthly review says only, "D30 retention for new users is 40%."

**Add comparisons.** The skill regards a bare absolute number as useless and tells Claude always to compare it with the previous period, the target and a benchmark. Suppose that last month's figure was also 40% and that the target is 55%. The number is now known to be flat and short of its goal.

**Split the aggregate.** According to the skill, segment analysis often shows that an overall metric hides important differences, and a flat total might be made of one segment growing while another shrinks. Suppose the breakdown shows exactly that: retention is rising in one user segment and falling in a second.

**Recommend a response.** The metric is missing its target, and the skill tells Claude to go beyond reporting the miss and recommend what to do. Here the recommendation might be to investigate the declining segment.

**Lead with the "so what".** The most important point belongs first. The revised opening could read: "D30 retention is flat at 40% against a 55% target, but one segment is declining while another improves. We recommend investigating the declining segment."

The revision ends in an action, which meets the skill's standard that reviews should drive decisions. By that standard, the first draft was not useful, because it led to no action at all.